A developer who adds only an advisor to a Claude Managed Agents (beta) agent gets more than an advisor: in a `multiagent_20261001` block, subagents and workflows start out switched on. An agent meant to seek strategic guidance from the advisor model and otherwise work alone has to opt out of each. This Python SDK call does so by disabling `subagents` and `workflows`:

```python
client.beta.agents.create(
    name="Backend engineer",
    model="claude-sonnet-5-6",
    system="You implement backend features end to end.",
    multiagent={
        "type": "multiagent_20261001",
        "subagents": {"type": "disabled"},
        "workflows": {"type": "disabled"},
        "advisor": {"type": "enabled", "model": "claude-opus-5-6"},
    },
)
```